**Worked example: a standards researcher in Claude Managed Agents (Python)**

The Claude Cookbook's multiagent notebook, published on July 15, 2026, builds a team that plans a one-week 7th-grade science unit. One member is a researcher subagent that searches the web and reports to a coordinator agent.

```python
import anthropic

client = anthropic.Anthropic()
MODEL = "claude-sonnet-5-5"

RESEARCHER_SYSTEM = """You research US middle school science standards.
Given a unit topic and grade level, use web search to find:
- The two or three NGSS performance expectations the unit should target
- What students are expected to already know, and where the topic leads next
- Two or three documented student misconceptions for the topic
Return via send_to_parent:
{"standards": [...], "prior_knowledge": ..., "leads_to": ...,
"misconceptions": [...], "sources": [...]}"""

standards_researcher = client.beta.agents.create(
    name="standards_researcher",
    description="Finds the NGSS standards and documented misconceptions for a science topic.",
    model={"id": MODEL, "effort": "high"},
    system=RESEARCHER_SYSTEM,
    tools=[
        {
            "type": "agent_toolset_20260401",
            "configs": [{"name": "web_search"}, {"name": "web_fetch"}],
        }
    ],
    betas=["managed-agents-2026-04-01"],
)
```

The prompt closes by naming both the return path and the format. The subagent is told to deliver its findings to the coordinator through `send_to_parent`, using the JSON keys spelled out in the prompt.

Web access comes from the `agent_toolset_20260401` toolset, whose `configs` list names `web_search` and `web_fetch`. As written, the agent has no domain restrictions. The configuration for these web tools also takes lists of allowed and blocked domains, which a production deployment can use to confine the researcher to the standards sites it should trust.

The `betas` argument carries `managed-agents-2026-04-01`, the standard Managed Agents beta header. It covers the `effort` field used here, and it equally covers per-thread `event_deltas`, `initial_events` on session creation and the optional version on agent updates.